**I looked for a `CMA_AUTH__...` environment variable to turn on SSO for self-hosted Claude Managed Agents and found nothing. Did I miss it?**

You didn't miss anything, because no such variable exists. Single sign-on is driven by `auth.issuers`, and that key can be set only in the server's YAML settings file. It lists the OpenID Connect issuers (identity providers) whose tokens the server will accept, and it has no default value.

On Docker Compose, the settings file is `compose.config.yaml`. On Kubernetes, it is the `server.config` value of the server Helm chart.

```yaml
auth:
  issuers:
    - name: corp
      issuer_url: https://login.example.com
      audiences: [cma-server]
      default_role: user
```

Use `default_role` only if everyone who can get a token for that audience should have access. Restart the servers after the edit and check that they started.